**Python example of tagging a Messages call with an end customer, please.**

Pass `user_profile_id` to `client.messages.create(...)` in the Anthropic Python SDK, next to `model`, `max_tokens` and `messages`. The value is the `uprof_` ID of the customer's user profile, which lets Anthropic distinguish that customer's traffic. The SDK converts the argument into the `anthropic-user-profile-id` header, so you don't write the header yourself.

```python
client = anthropic.Anthropic()

# profile_id is the uprof_ ID read from your customer record
message = client.messages.create(
    model="claude-opus-5-6",
    max_tokens=1024,
    messages=[{"role": "user", "content": "Summarize today's tickets."}],
    user_profile_id=profile_id,
)
```

Other tools spell the option differently: `.userProfileId()` in Java, `userProfileID` in PHP, `UserProfileID` in C# and Go, and `--user-profile-id` in the `ant` CLI.